To get tidy product listings, the developer of a secondhand furniture marketplace relies on a trick: she writes the first few characters of Claude's reply herself, an opening curly brace, and lets the model carry on from there. She now plans to switch the listing generator to Claude Sonnet 5.6 and wonders whether the trick will survive.

Supplying the start of the model's answer is known as prefill, and it needs attention before the switch. Prefill is among the request settings that can return a 400 error on Claude Sonnet 5.6, whose Claude API model ID is `claude-sonnet-5-6`.

Her next step is to search the codebase for every request that begins the reply on the model's behalf, then review each one against the "Request requirements" part of the Claude Sonnet 5.6 migration guide (https://platform.claude.com/docs/en/models/sonnet-5-6/migration-guide#request-requirements). Forced tool use and sampling parameters appear there too, so she can check all three in one pass.